Ingrid, a research software engineer, wrote a tool for her lab's Python MCP server that returns a JSON object of sample records. Its docstring reads only "Gets samples." She asks whether that is enough to ship.

By the Tool Configuration checklist in the mcp-builder skill's Python MCP guide (Anthropic's anthropics/skills repository), it is not. All tools must have comprehensive docstrings with explicit input and output types. When a tool returns a dict or JSON, as hers does, the docstring must also include the complete schema structure of that return value. The docstring carries weight because FastMCP, the framework in the MCP Python SDK, generates a tool's description and inputSchema automatically from function signatures and docstrings. Ingrid rewrites hers to state each parameter's type and to lay out every key in the returned object.